A car-rental company's rotation script has three steps with no pause between them: create a new fleet-system key, give it to Claude, and cancel the old key at the vendor. A reviewer asks whether a Slack request arriving seconds later could still carry the cancelled key.

It could. The fleet-system key is the secret of a credential in a Claude Tag Bundle, which lets Claude work with outside services from Slack. After an update through the Claude Tag API (beta, Claude Enterprise organizations only), Claude Tag starts using the new secret within about a minute, so the change isn't instant.

Add a wait of a few minutes between the update and the revocation of the old secret at the service. Tasks that Claude began before the rotation get the new secret too, because the switch includes work that's in progress.